# Annotated prompt: a weekend stock reconciliation with Claude computer use

The prompt below goes to Claude Sonnet 5 with `computer_toolset_20260801`, the toolset whose member tools (such as `screenshot`, `left_click`, and `type`) your application executes on a desktop. Each numbered line answers a known limitation.

```text
1. Work in the warehouse app first. Finish reading it before you open the spreadsheet.
2. If the item list does not move when you scroll, press Page Down.
3. In the spreadsheet, select one cell at a time and confirm the selection before typing.
4. If a selection fails, try again.
```

**Line 1.** A warehouse program is a niche application, and the job involves two applications. Either condition might lower reliability. Sonnet 5 might also pick the wrong tool or take an action nobody expected, so a complex request like this one deserves careful prompting.

**Line 2.** The scroll action accepts a direction (up, down, left, or right) and an amount. Some applications ignore it, and a keyboard alternative such as Page Down can help there.

**Line 3.** Individual cells are selected with the fine-grained mouse actions `left_mouse_down` and `left_mouse_up`, along with modifier-key combinations.

**Line 4.** Even with those actions, a complex spreadsheet operation might take multiple attempts.

**Why the job runs on a weekend.** Computer use might be too slow compared with a person performing the same clicks. It suits work where speed isn't critical and the environment is trusted, with background information gathering and automated software testing as typical cases. A reconciliation that nobody needs before Monday, running on the company's own test desktop, fits that description.